**Our company merged two teams, and the Google Cloud project we connected to Anthropic now belongs under the other team's Anthropic organization. Is there an admin setting to transfer it?**

There's no self-service transfer. Once an AWS account, Google Cloud project, or Azure subscription is linked in Anthropic's Verification Portal (portal.anthropic.com), you can't move it to another organization yourself, and you can't unlink it yourself either. Both changes are requests to Anthropic: contact your Anthropic account team, or reach Anthropic support at https://support.claude.com/en/articles/9015913-how-to-get-support.

Removing the verification access in Google Cloud won't get you there, because the project stays linked afterward. For future links, check the organization name at the bottom of the portal's sidebar before you start.